Analytics chat on Claude's Enterprise plan answers questions about seats, users, groups, and teams. On seats and users, it can report the seat utilization rate, seats that haven't been used in 30 days, top spenders, least active users, and the number of pending invites. On groups and teams, it can show spend by group, where the organization gets the most value per seat, and which teams doubled their Claude usage this month. Queries that list individual users return up to 20 users at a time.